An executive assistant or comms partner who writes on someone's behalf can be given that person's voice profile to draft with. Colleagues who want drafts in their own style take a different route and build a separate profile the same way in Claude Cowork. The skill involved is `/my-voice`, which is designed to be personal to one writer.